In `#grant-writing` at a wildlife nonprofit, Amara mentions Claude and gets nothing back. A coworker tried earlier and received only a notice. Claude answers normally in other channels.

The likely cause is that this channel is still set to **Legacy (disabled)**. Legacy is the earlier Claude in Slack, which is retired, and a mention in a channel left on that setting gets a notice or no reply. Its successor is Claude Tag, the second generation of the Claude app in Slack.

Amara needs an admin to move the channel off Legacy. The admin goes to **Claude's access > Channels** at `claude.ai/admin-settings/claude-tag?access=channels`, opens the page for `#grant-writing`, switches to its **Advanced** tab, and sets **Claude Tag version** to **New**.